**Critical rules on optional components and naming**

The `plugin-structure` skill in Anthropic's plugin-dev plugin lists critical rules for Claude Code plugins, and two of them concern which directories exist and what they are called. The "Optional components" rule says to create directories only for components that the plugin actually uses. The "Naming convention" rule says to use kebab-case, meaning lowercase words joined by hyphens, for all directory and file names. The skill's own examples include names in this form, such as `code-reviewer.md`, `test-generator.md` and `database-migrations/`.